**Moving Claude Code's plugin files, and what stays behind**

By default, Claude Code puts plugin files and the records of their state in `~/.claude/plugins`, a location called the plugins root. You can move that root elsewhere, but the folders tied to claude.ai sync don't move with it. Plugins synced from your claude.ai account stay in `~/.claude/plugins/synced/`. Those the sync has removed, such as when you stop syncing or switch one off on claude.ai, stay in `~/.claude/plugins/.trash/`. To relocate everything else, set `CLAUDE_CODE_PLUGIN_CACHE_DIR`.